**Q: What are Claude's in-chat diagrams actually for? Decoration?**

Their purpose is to assist with your understanding. When Claude builds a diagram, chart, or interactive visual directly in a conversation, the point is to help you grasp the topic you're discussing. If you're studying how the stages of a process connect, for example, you could ask Claude for a diagram, interact with it, and ask follow-up questions about the part that confuses you.

That purpose is different from making artwork: Claude doesn't generate photos or illustrations the way image-generation tools do. The in-conversation visuals are generated using HTML and SVG, and the feature is in beta on Claude web and desktop.